Dana administers developer laptops and requires Claude Code to run inside a sandbox, a restricted environment for its work. She asks whether a settings file checked into some repository could loosen her rules.

Claude Code 2.1.285 changed sandbox settings to limit what project settings, the ones that belong to a single project, can do. They cannot:

- widen or turn off an admin-required sandbox
- replace the proxy behind a managed deny list
- extend a strict allowlist
- reopen managed read-denies, the administrator's blocks on reading

If a developer on Dana's team clones a repository whose settings try to switch off the sandbox that she requires, those settings cannot do it on version 2.1.285. The same holds when a project tries to add entries to a strict allowlist or swap in another proxy behind her managed deny list.